Before rolling out an activity summary for his sales team, an operations manager wants to know which kinds of tools it draws on. He is also puzzled by names in the instructions that begin with two tildes.

The digest skill in Anthropic's Enterprise Search plugin tells Claude to identify which MCP sources are connected, meaning the tools added in the user's MCP settings. It uses the same approach as the plugin's search command. The tilde names are placeholders for six categories:

- `~~chat`: channels, DMs, mentions
- `~~email`: inbox, sent, threads
- `~~cloud storage`: recently modified docs shared with the user
- `~~project tracker`: tasks assigned, completed, commented on
- `~~CRM`: opportunity updates, account activity
- `~~knowledge base`: recently updated wiki pages

To understand unfamiliar placeholders or check which tools are connected, the manager should read the plugin's CONNECTORS.md file.